**Q: My company has revenue in the billions but one segment in the millions. I assume the fsi-strip-profile skill is fine showing revenue in $bn and that segment in $mm?**

That mix is what the skill rules out. The fsi-strip-profile skill, which sits in the investment-banking plugin of Anthropic's anthropics/financial-services repository, has two normalization rules for the financial data in a strip profile. All amounts are converted to one consistent currency, and one scale is used throughout: "$mm or $bn throughout, not mixed". For your company, that means total revenue and the smaller segment both appear in $mm (millions), or both appear in $bn (billions).